**Tagging a million recipe comments on a small budget**

A cooking community wants every reader comment labeled as a tip, a substitution or a complaint. Its lone developer saw the $10 / $50 rates of Claude Mythos 5, assumed that a very large context window always costs that much, and started writing keyword rules instead.

Claude Haiku 5.5 offers the same 1M-token context window and 128K max output, priced from $0.10 per million input tokens and $0.50 per million output tokens. "From" marks these as starting prices, so the full price list is worth checking before fixing a budget.

Claude Haiku 5.5 has adaptive thinking, meaning that the model decides how much to think, steered by the effort parameter. Its default effort on the Claude API is `medium`, and its reliable knowledge cutoff is June 2026. Claude Mythos 5 defaults to `high` and requires verification through Anthropic's programs.